**How to extend Claude Code with plugins, using the features of 2.0.12 through 2.0.32**

Claude Code, Anthropic's agentic coding tool for the terminal, gained its Plugin System in version 2.0.12. A plugin extends the tool with custom commands, agents, hooks and MCP servers, and plugins come from marketplaces.

1. **Use the management commands.** Version 2.0.12 supplied these for handling plugins:

```
/plugin install
/plugin enable/disable
/plugin marketplace
/plugin validate
```

The first three manage plugins. The last, `/plugin validate`, checks a plugin's structure and configuration.

2. **Configure plugins for a whole repository.** The same release added `extraKnownMarketplaces`, which provides repository-level plugin configuration for team collaboration.

3. **Point at a branch or tag.** Plugins and marketplaces that are git-based gained branch and tag support in 2.0.28. The reference uses fragment syntax, with the branch written after a `#`:

```
owner/repo#branch
```

4. **Check the version before relying on Skills.** Support for Claude Skills arrived as its own changelog entry in 2.0.20, after the Plugin System.

5. **Show a message when Claude Code starts.** Version 2.0.32 added the `companyAnnouncements` setting for displaying announcements on startup.

A team that wanted everything in these steps needed at least 2.0.32. One that only needed plugins and `extraKnownMarketplaces` could work from 2.0.12, while references in the `owner/repo#branch` form required 2.0.28.